`tool.check` is the hook through which Claude Code's privacy mod reads tool calls to keep the user's email address from going out as a client's identity. Its test is two word matches over the whole text: one for the address, and one for a word that declares who is calling, such as `User-Agent`. The address counts in any letter case and also when it is percent-encoded. The mod has no parser, on purpose, because leaving one out keeps the test simple.